**Questions and answers on hookify's console.log warning**

*What is hookify?*
Hookify is a plugin in Anthropic's GitHub repository anthropics/claude-plugins-official. It creates hooks from markdown configuration files, each of which pairs a pattern to watch for with a message to display on a match.

*Does it come with a rule for `console.log`?*
It includes an example of one. The file `plugins/hookify/examples/console-log-warning.local.md` defines `warn-console-log`, a rule that issues a warning when a `console.log` statement is being added.

*What text sets the rule off?*
The rule looks for the literal characters `console.log(`. Its regular expression is written as follows:

```
console\.log\(
```

Backslashes precede the dot and the opening parenthesis. Escaping them this way makes the expression treat both as literal characters.

*Where is the warning text defined?*
The warning is the markdown body of the same file, placed below the YAML frontmatter (the block of settings at the top). That body is what gets shown when the pattern matches.

*What does the warning say?*
It is headed "Console.log detected" and opens with "You're adding a console.log statement. Please consider:". Three questions follow:

- "Is this for debugging or should it be proper logging?"
- "Will this ship to production?"
- "Should this use a logging library instead?"

The first question separates debugging output from proper logging, the second asks about production, and the third points to a logging library as an alternative to the statement being added.